**I authorized GitHub on claude.ai/code, and public repos clone fine. Why can't the cloud session work in my company's private one?**

Approving the GitHub authorization in the browser lets a Claude Code cloud session clone any public repository, but private repositories take one more step. Install the Claude GitHub App on every GitHub account or organization that owns a private repository you want to use. For a company repository, a GitHub organization owner may have to approve the installation. If you clicked **Skip** when claude.ai/code asked you to install the app, that simply put the installation off. You can do it now at https://github.com/apps/claude/installations/new.